**Batch-level facts and request-level outputs come from different calls**

Questions about a whole batch in Claude's Message Batches API, such as its `id` or `processing_status`, are answered by the Message Batch object. The Anthropic Rust SDK hands that object back from `batches.create` and again from `batches.retrieve`. What each individual request produced is fetched separately and consumed line by line, calling `results.try_next().await?` until `None` comes back. The method that provides those lines is `batches.results`.

```rust
let mut results = batches.results(&batch.id).await?;
while let Some(line) = results.try_next().await? {
    let id = line.custom_id;
    println!("[{id}]");
}
```